**Q: OK, so suppose I look up a Claude Tag Bundle in Terraform. What do I actually get back, and which fields might come back empty?**

The `anthropic_beta_claude_tag_bundle` data source in the Anthropic Terraform provider exposes six read-only attributes, all of type String:

- `id`: the Bundle's identifier, starting with `capp_`.
- `display_name`: the Bundle's name, which is always set.
- `description`: what the Bundle is for, null when it has none.
- `instructions`: instructions for Claude, null when it has none.
- `created_at`: the time the Bundle was created.
- `updated_at`: the time of the last change to the Bundle.

The two attributes documented as possibly null are `description` and `instructions`, so configuration that reads them should allow for a null value.